**Filling in a feature comparison table. What goes in the HIPAA and ZDR columns for Claude Managed Agents permission policies?**

Write "not eligible" in both columns. Permission policies, the rules that decide which tool calls an agent may run, share the data handling status of Claude Managed Agents (beta) as a whole.

The two columns differ in their footnotes. HIPAA has none: the exclusion applies to all Managed Agents sub-features, so permission policies get no separate treatment. Zero data retention (ZDR) has a single exception, which is self-hosted Managed Agents under Legacy ZDR. Outside that one arrangement, Managed Agents is not ZDR eligible.